**Case study: the plugin that ignored its marketplace default**

An administrator at a Claude Enterprise organization changed the default for the `engineering-tools` marketplace, and every plugin in it followed except one. A marketplace's `default_installation_preference` is the organization-wide value only for plugins in it that have no setting of their own. On an organization marketplace it reads `not_available` if never set, and on a member's personal marketplace it is `null`. The outlier held its own organization-wide installation setting, so the default did not reach it.

Changing the default again would not have helped. The fix was to remove the plugin's own setting through the Plugins API, with `organization` as the target and an Enterprise Admin API key holding `write:plugins`. In the Python SDK the target comes first and `plugin_id` is passed by keyword:

```python
client = anthropic.Anthropic()

client.organization.plugins.installation_settings.remove(
    "organization",
    plugin_id="plugin_01Hq3vX8kZcN2mB7pR4tY9wL",
)
```

Afterward `organization_installation_preference_inherited` was `true`. The plugin took the marketplace's default and tracked later changes to it. Two groups held their own settings on the plugin, and both settings survived untouched.

A colleague then ran the same call a second time and received `404`. A target with no setting of its own answers that way, and the `organization` target of a plugin that already inherits its marketplace's default is such a target.

Someone had also suggested deleting and recreating the marketplace by script. The Plugins API cannot do that. It reads marketplaces and sets an organization marketplace's default installation setting, while creating a marketplace, connecting it to a repository and deleting it all happen in claude.ai.

The API is limited to Claude Enterprise: Claude Console organizations and organizations with HIPAA readiness enabled do not have it.